videosdk-linux-qt-quickstart is a GUI template for the Zoom Video SDK for Linux. The Zoom plugin's video-sdk/linux skill lists its features as a Qt6/Qt5 cross-platform GUI, video rendering with QPainter and QImage, YUV-to-RGB conversion (ITU-R BT.601), ALSA audio playback, device selection for camera, mic and speaker, and a session management UI. Its key components are `QtMainWindow` (main window with controls), `QtVideoWidget` (video display widget), `QtVideoRenderer` (rendering logic), `QtPreviewVideoHandler` (self video preview) and `QtRemoteVideoHandler` (remote video streams).